Ticket routing counts as classification: Claude analyzes a support ticket's content and places it in one of a set of predefined categories. The categories can reflect issue type, urgency, required expertise or other relevant factors. The prompt that drives this contains the ticket text and asks for a label. For a first draft of that prompt, the metaprompt recipe from the Claude Cookbook can have Claude do the writing.